# Internal help desk reply: artifact download failing with 404

**Ticket:** "Our exporter keeps retrying one artifact from the Compliance API. The Activity Feed shows no `claude_chat_deleted` event for its chat, so the artifact should still exist."

```text
Artifact version not found: 'claude_artifact_version_01KmNpQrSt3UvWxYz5AbCdEfG'
```

**Reply:**

Both artifact endpoints in Anthropic's Compliance API send this 404 `not_found_error` when the ID matches no artifact version that can be read, so switching endpoints will not help. Artifacts are usually deleted together with the chat they were created in, and that includes a user deleting the chat in claude.ai. Exceptions exist, so check the chat before concluding anything.

The quiet feed does not settle it. If your organization's retention policy removed the chat, the chat returns 404 `Chat conversation not found` and no `claude_chat_deleted` activity is recorded. Relying on delete activities alone misses exactly this case.

Please call Get chat messages for the chat that produced the ID, then stop at the first outcome that fits:

1. `deleted_at` is populated on the chat, or a `claude_chat_deleted` activity names it. The content is gone, so take the ID out of the queue.
2. The call returns 404. Treat this as a chat-not-found problem, where retention removal is one of the possible causes.
3. The chat is not deleted. Compare your ID with the `artifacts` and `generated_files` arrays on its messages.

The same three steps apply to `claude_gen_file_...` IDs, should the exporter fail on a tool-generated file next. Reply with the outcome and the `request-id` header value if it needs escalating.